A freight-quoting company runs its own worker process that asks for the next agent job. The worker has read permission, and its request is a plain HTTP `GET`, yet the call is refused.

On Claude Platform on AWS, handling self-hosted environment work for Claude Managed Agents requires the AWS IAM action `ProcessEnvironmentWork`. Polling falls under that action despite its HTTP method, so `GetEnvironment` does not authorize it. The covered routes are:

```text
GET  /v1/environments/{id}/work/poll
POST /v1/environments/{id}/work/{work_id}
POST /v1/environments/{id}/work/{work_id}/ack
POST /v1/environments/{id}/work/{work_id}/heartbeat
POST /v1/environments/{id}/work/{work_id}/stop
```

The fix is to grant `aws-external-anthropic:ProcessEnvironmentWork` to the worker's principal. That one action lets it poll, post to a work item, and call the acknowledge, heartbeat and stop routes. The AWS managed policy `AnthropicSelfHostedEnvironmentAccess` includes it.